While reading her monthly recap in Claude, Noor, a podcast producer, decides she wants some boundaries on how long and how late she chats. She has the older Settings layout, where the recap is found at Settings > Reflect. In that layout the recap carries a link labeled "Set quiet hours and breaks". It refers to two controls: break reminders, which nudge her after a chosen amount of daily time with Claude, and quiet hours, which add light friction during windows she reserves. The same controls are under Settings > Time and focus in the older layout, or Settings > Wellbeing otherwise, and they work independently of the recap. They are in beta on Free, Pro, Max, and Ultra plans.